Google Cloud projects, not workspaces, set the reach of an IAM role on Claude Models on Google Cloud (Anthropic managed). A role applies to every workspace in the project, so workspaces within one project don't limit who can read, use or manage their resources, tenants' custom Agent Skills included. Claude Platform on AWS works at a finer grain, since an IAM policy there can name a single workspace and grant or deny access to it.